A guitar-lesson app has a practice coach built on the Messages API. When a student writes in about a coach reply that failed, the developer matches server timestamps against a sign-in table to guess which request was theirs.

Mixpanel, one of Anthropic's tracing partners, fits this need: Claude OpenTelemetry (OTel) traces sent to Mixpanel are tied to the application's users. A trace is the full record of one request, and its spans carry identifiers, timing, status and token counts.

The developer can trace from the Anthropic SDK by registering a tracer provider, or have an Admin add a destination in the Claude Console or through the Admin API. The default content mode is Metadata only, so seeing the student's actual prompt and the reply requires Full content, which Mixpanel then stores under its own access and retention settings.